Claude Science, Claude's beta toolset for scientific research, is set up in three stages when an organization has zero data retention (ZDR) for Claude Code. First, an Owner checks that Cowork is on, selects **Set up** in **Organization settings > Claude Science**, and turns on **Members' computers**. Second, members add **Claude Science** from **Plugins** or **Customize** in the sidebar, unless an Owner installed it for them. Third, members start a Cowork task in the Claude desktop app, version 19.28495.1 or later. This path is unavailable with HIPAA compliance enabled or a customer-managed encryption key on only some workspaces, and Cowork sessions aren't covered by ZDR.